**Which web frameworks have a ready-made example for Zoom's Video SDK UI Toolkit?**

There are four: React, Angular, Vue.js and Vanilla JS, the last meaning plain JavaScript with no framework. That list comes from the Video SDK UI Toolkit reference in the `video-sdk` skill of the Zoom plugin for Claude, which lives in Anthropic's `anthropics/knowledge-work-plugins` repository on GitHub under `partner-built/zoom-plugin`. The UI Toolkit is a pre-built, low-code video chat interface powered by Zoom Video SDK, so you get ready-to-use video components without building the UI from scratch. The reference pairs each of the four frameworks with its own sample repository under the `zoom` account on GitHub.